**Full-conversation resume after a `thread_` error code**

A full-conversation resume is a recovery path for the Claude API's Resumable Messages beta after a continue request on a message thread returns an `error_code` that begins with `thread_`. The request goes either in a new thread or without `thread`. It includes:

* `system` and `tools`
* the earlier turns
* the complete blocks of the paused turn
* the same resumption token
* the same beta headers

A new thread remains subject to the limit on which fields can change when a turn is resumed.